The `slack` argument of `anthropic_beta_claude_tag_slack_channel`, a resource in the Anthropic Terraform provider, gives Slack's own identifiers for the channel to set up for Claude Tag. The organization must own the Slack workspace that it names. The argument cannot be updated in place, so changing it replaces the resource: Terraform destroys it and creates it again.

```terraform
slack = {
  channel_id   = "C0456EFGH"
  workspace_id = "T0123ABCD"
}
```

The IDs shown are samples.